Priya manages a dental practice's front desk and has two Claude accounts, one personal and one for work. After switching between them on her Android phone, she found that the notes she had typed into her home screen morning digest were gone.

The digest is a Claude-made home screen widget, a Claude for Android feature in beta on the Pro, Max, and Ultra plans. Its content comes from a scheduled task, which Claude sets up in the chat for content such as a morning digest. When a widget uses a scheduled task or a connected app (a connector), switching to another account or organization erases the data entered into it. Those entries were saved only on her phone and aren't in her backups. Before the next switch, Priya should copy anything she typed into a widget of this kind.